A developer building a build-server assistant on the Claude API wants Claude to run commands and change config files on her own machines. She has started drafting tool names and argument formats by hand, and she wonders whether Anthropic already has something that still runs on her hardware.

Anthropic-provided client-side tools match that need. For these tools, Anthropic defines the name, the schema and the pattern in which Claude uses them, so she can stop designing her own. Execution remains her job: her harness, meaning the application code that receives Claude's tool calls and handles them, performs each action. Anthropic also supplies reference implementations, which she can start from for bash and the text editor, the two client-side tools that cover shell commands and file edits.